# The documents behind MCP OAuth Client Credentials

The OAuth Client Credentials extension to the Model Context Protocol (`io.modelcontextprotocol/oauth-client-credentials`) gives MCP machine-to-machine authentication: a client proves its own identity to an authorization server and gets an access token with no browser redirect and no user interaction. The extension builds on two existing RFCs and has its own specification, and each answers a different kind of question.

The foundation is RFC 6749, the OAuth 2.0 specification. Its section 4.4 defines the Client Credentials Grant, which is the flow the extension brings to MCP. The token request in the extension's JWT flow carries `grant_type=client_credentials`.

The second standard is RFC 7523, which specifies JWT Bearer Assertions. In this credential format, which the extension recommends, the client signs a token with its private key, and the authorization server checks the signature against the client's registered public key. A developer asking how the assertion is formatted should read RFC 7523. The other format the extension supports is a client ID and secret.

The MCP-specific rules are in the extension's full technical specification, which contains the normative requirements, meaning the rules that bind an implementation. It is kept in the `ext-auth` repository at this path:

```
specification/stable/oauth-client-credentials/2026-07-28/oauth-client-credentials.mdx
```

That same repository, at github.com/modelcontextprotocol/ext-auth, also holds source code and reference implementations.

| Question | Where to look |
|---|---|
| What is the underlying OAuth 2.0 grant? | RFC 6749, section 4.4 |
| How is a JWT assertion formatted? | RFC 7523 |
| What does the MCP extension require? | The specification in `ext-auth` |
| Where is working code? | The `ext-auth` repository |